**Making sure a waiting call gets its reply**

A tool call that needs something from your client, whether an approval decision or a custom tool's output, stays open until that reply arrives. In a Claude Managed Agents session with async tools (other work proceeds in the meantime), a failed send would leave the call unanswered. Delivering these events therefore deserves additional attempts. The Python SDK setting for this is `max_retries`, applied through `with_options`, with 100 as an example value:

```python
client.with_options(max_retries=100).beta.sessions.events.send(session.id, events=[reply])
```